# Checklist: a supervised agent console on the TypeScript Agent SDK

This checklist is for an application in which a person watches a `query()` session and answers permission prompts.

- [ ] **The operator knows which calls reach the prompt.** The `canUseTool` option is a custom permission function, called only when the permission flow falls through to a prompt. Anything auto-approved by `allowedTools`, an allow rule or `permissionMode` bypasses it. Actions that no mode auto-approves aren't pre-approved by an allow rule.

- [ ] **Auto mode gaps are routed deliberately.** When auto mode's safety check isn't available, tool calls are denied by default. On Agent SDK v0.3.339 or later, `askWhenAutoModeCannotCheck: true` hands them to `canUseTool` instead. An allowed call runs unchecked, so the option suits only a callback that a person answers. Some denials remain, for example when the check times out, and a session that loads any custom auto mode block rule has all such calls denied.

- [ ] **The "skip permissions" switch is prepared, if offered.** Moving a session from another permission mode to `bypassPermissions` through `setPermissionMode()` requires `allowDangerouslySkipPermissions`, a boolean that defaults to `false`.

- [ ] **Subagent progress is visible.** `agentProgressSummaries: true` (default `false`) puts a one-line summary in the `summary` field of `task_progress` events, for background and foreground subagents alike.

- [ ] **Recovery paths exist.** `enableFileCheckpointing: true` turns on file change tracking for rewinding. `continue: true` reopens the most recent conversation, and `forkSession: true` with `resume` branches to a new session ID rather than continuing the original. All three are `false` unless set.